After moving her catering company from one accounting system to another, an owner asks how unfinished entries will be spotted now that the software marks them differently.

The month-end-prep skill in Anthropic's small-business plugin relies on each ledger's own "needs attention" signal when it pulls the month's records. In QuickBooks, that means uncategorized lines, which appear as "Uncategorized," blank or "Ask My Accountant," along with the Needs Review flag. In Xero, the signal is bank lines still unreconciled at month end. In Zoho Books, it is the `uncategorized_transactions` count on each bank account. The skill tells Claude to flag these immediately. If the caterer went from QuickBooks to Xero, her list would therefore change from uncategorized and Needs Review lines to bank lines left unreconciled when the month ended.